**Q: I manage our roadmap, and we have a pile of work we keep shelving as too costly. Would agentic coding change that math?**

Anthropic argues that it does. In its article on the key benefits of agentic coding, where AI agents such as Claude Code execute whole development tasks autonomously, it says the compound effect of faster development transforms project economics. Tasks that once seemed too expensive become feasible. Technical debt that would take months to address gets resolved incrementally. The article also says teams can iterate faster, experiment more, and respond to user feedback immediately rather than planning their sprints around implementation capacity.